For Claude to use an organization's tools from Slack, an admin first sets up connections to those tools. The secrets behind them are added to requests at the network boundary, which lies outside the sandbox where the Claude Tag session does its work. The component that performs this attachment is named Agent Proxy.